"Largest / medium / small" is the vocabulary for savings ceilings in a Claude API cost profile produced purely by reading code. It applies when there are no usage and cost reports, no app-side `usage` logs and no bill total. An order-of-magnitude band is the accepted alternative to these relative buckets. In both forms, specific figures are left out of the report.